Viktor's platform team runs several GitHub organizations. In one of them, Claude Approvals appears to follow a different policy than it did last week, and he suspects that someone pointed it at another repository. The Claude Compliance API has an activity scoped to exactly this:

```
GET /v1/compliance/activities?activity_types[]=claude_code_approvals_org_policy_updated
```

`claude_code_approvals_org_policy_updated` is recorded when an admin changes the organization policy setting of Claude Approvals for one GitHub organization. The change can be to whether that organization's policy applies, or to which repository holds the policy. Viktor should not confuse it with `claude_code_approvals_org_settings_updated`, which records Claude Approvals being set on or off for the whole Claude organization.